To keep naming tidy, a fleet-telematics team called its deployment role `anthropic-efs-deployer`. Now that role is refused on the very Amazon S3 bucket the team set up for its Claude-powered driver-report feature.

The name is the cause. The bucket policy in the Enterprise Frontier Safeguards (EFS) CloudFormation template for a customer-held bucket denies `s3:*` to IAM roles named `anthropic-efs-*`. The only exception covers roles in the same AWS account, with no path, that match `anthropic-efs-${RoleDigest}-*`, where RoleDigest is the 20-character value that makes a stack's role names its own.

Two statements do this. `OnlyThisStacksAnthropicRoles` turns away matching roles from other accounts and other stacks. `NoAnthropicRoleUnderAPath` turns away any role whose ARN matches `role/*/anthropic-efs-*`.

The fix is a deployment role with `anthropic-efs-` in neither its name nor its path. The policy itself should stay as deployed.